# Computing the fallback score table by hand

The claude-api skill's report builders need `node` or `bun`. On a machine that has neither, an eval's results are delivered as a markdown table derived from `results.jsonl`, accompanied by the paths of the trace files. Writing an HTML report by hand remains off the table.

Each line gives the case, its split and one figure per variant. That figure is the primary metric averaged over the reps (repeated runs of a case) whose status is ok. Consider one case run three times under two variants:

- `baseline` scored 1.0, 0.0 and 0.5, and all three reps were ok.
- `v1` scored 1.0 and 0.8, and its third rep hit an API error.

The `baseline` mean is 1.5 / 3 = 0.50. The `v1` mean leaves out the failed rep, giving 1.8 / 2 = 0.90. Treating the error as a zero would report 0.60, which is wrong.

```markdown
| case | split | baseline | v1 |
|---|---|---|---|
| case_3 | <split> | 0.50 | 0.90 |
```

These values equal the ones a builder would have written to `trajectory/scores.tsv`.

Two situations send the author to the skill's `shared/evals/report/SCHEMA.md`. The first is results that land in a different shape: the file is the field reference, and writing a custom adapter is a feature of the full viewer only. The second is a user asking for something the deliverable does not show, such as a chart, a diff on the page or a dashboard. Its "Pages beyond `report.html`" section describes how to add one, always alongside the deliverable and never as its replacement.